**Three ways a Claude Code plugin authenticates to an MCP server**

The mcp-integration skill in the plugin-dev plugin (anthropics/claude-plugins-official) describes three authentication patterns for Model Context Protocol (MCP) servers, each tied to particular server types.

*OAuth* applies to SSE and HTTP servers, and Claude Code handles it automatically. The configuration holds only a type and a URL, the user signs in through the browser on first use, and nothing else needs configuring:

```json
{
  "type": "sse",
  "url": "https://mcp.example.com/sse"
}
```

*Token-based authentication* sends a static or environment-variable token in the server's `headers`. The skill asks authors to document the required environment variables in the README.

```json
{
  "type": "http",
  "url": "https://api.example.com",
  "headers": {
    "Authorization": "Bearer ${API_TOKEN}"
  }
}
```

*Environment variables* serve stdio servers, which run as local processes. Configuration and credentials travel through the `env` object:

```json
{
  "command": "python",
  "args": ["-m", "my_mcp_server"],
  "env": {
    "DATABASE_URL": "${DB_URL}",
    "API_KEY": "${API_KEY}",
    "LOG_LEVEL": "info"
  }
}
```

The main difference lies in who supplies the credential. With OAuth, the user authenticates interactively in a browser. With headers or `env`, a placeholder such as `${API_TOKEN}` or `${DB_URL}` is substituted from an environment variable in the user's shell.

The skill's token management rules cover all of this. It recommends keeping tokens in environment variables, listing the needed variables in the README, and letting the OAuth flow handle authentication. It also names three things never to do: hardcode a token in configuration, commit a token to git, or share a token in documentation.